**Configuring Google Cloud without naming one location**

You don't have to pick a specific Agent Platform location for a self-hosted Claude Managed Agents server that calls Claude Models on Google Cloud (Google managed), but you can't omit the setting. Write `global` as the `region`. If you do name a location of Google Cloud's Agent Platform, it has to offer your models. The Google Cloud project that hosts the calls and pays for them goes in `project_id`.

```yaml
inference:
  provider: vertex
  region: global
  project_id: my-project
```